When a vending-machine operator's route-planning agent ran from a desktop script, the developer approved its risky tool calls from the live event stream. Now the job runs on a schedule, and the first call that needs approval simply waits.

This is expected on Claude Managed Agents. A scheduled session, started by a deployment, has no client streaming it. A tool-use event whose `evaluated_permission` is `ask` pauses the call until a `user.tool_confirmation` event answers it, and with nobody listening the call waits indefinitely.

The developer has to add separate code that lists the session's events, finds each paused call and sends `user.tool_confirmation` for it. That code needs a decision policy. The safe default is to deny the call unless the user has supplied a rule that covers it, such as the operator stating which restocking actions may go ahead unattended.